**We have a Hosted on Azure deployment in Microsoft Foundry. Can a Claude Fable model use per-message effort there?**

No. Per-message `effort`, set with `output_config` on a system message under beta `mid-conversation-output-config-2026-07-01`, reaches the Fable models on Foundry only through Hosted on Anthropic deployments. The same limit applies to the Mythos models and Claude Opus 5.6.

Apart from that hosting condition, Foundry covers every model that supports the feature: Claude Fable 5.2, Fable 5.1, Mythos 5.2, Mythos 5.1, Opus 5, Opus 5.5, Opus 5.6, Sonnet 5.5, Sonnet 5.6 and Haiku 5.5 (Sonnet 5.5 and Haiku 5.5 with thinking on only).

If you're comparing clouds, Claude Platform on AWS has a different gap: it doesn't offer per-message effort for the Claude Mythos models.